**A seasonal accountant leaves in April and returns in January**

A tax practice employs Grace only during filing season. The practice manager wants her Claude seat to go to someone else over the summer, but worries that Grace will start from nothing next year. He also assumes that taking her off will shrink the plan by one seat.

On Claude Team and Enterprise plans, removing a member has clear effects. Grace loses access to the organization immediately, and the seat she occupied becomes available to assign to another user. If the manager re-adds her later using the same email address, her account history is maintained, so he should invite that exact address in January.

His assumption about plan size is wrong. Removal frees the seat for reassignment but doesn't automatically reduce the plan's total seat count. Reducing seats is a separate step.